**Will we get an email if someone adds a certificate authority to our Claude Enterprise MCP tunnel?**

No. Anthropic sends no email about a certificate authority (CA) change on a Claude Enterprise MCP tunnel, so spotting a CA that you didn't add is your organization's job. The CA list matters because Anthropic verifies your proxy's server certificate against the tunnel's CA certificates. An attacker who holds both a connect token and a setup token can add their own CA, run a proxy that Anthropic trusts, and read your requests. Look for unfamiliar CAs on the tunnel's page in **Organization settings > Tunnels**, and in the Compliance API if that's turned on.